Padlet is a visual board platform. Its boards are collaborative and are called padlets, so the lowercase word names a single board while the capitalized word names the platform. Teachers, students, and teams use padlets to collect content, organize it, and share it. The Claude marketplace lists a Padlet connector that lets a user work with these boards from a conversation with Claude.